1Password for Claude, in beta for paid plans on Claude Desktop for macOS, reduces credential exposure, yet browser-based AI still carries risk. Users should read each approval prompt so they know which credential Claude is requesting before it gets used. Before working with sensitive accounts, they should also review the Claude Help Center article "Use Claude in Chrome safely".